**Q: New to this. People keep mentioning a plugin's "manifest" in Claude Code. Which file is that, and where do I look up what can go in it?**

The manifest is `plugin.json`, the JSON file that names a Claude Code plugin. It sits in a `.claude-plugin/` folder inside the plugin's root directory, for example `my-plugin/.claude-plugin/plugin.json`. A small one looks like this:

```json
{
  "name": "my-plugin",
  "description": "Migrated from standalone configuration",
  "version": "1.0.0"
}
```

For the complete picture, use the plugin manifest reference in the Claude Code docs, which covers every `plugin.json` field, path rule, and directory. Path rules matter in practice: if `skills/` is placed inside `.claude-plugin/`, or a `skills` entry in the manifest points at a file instead of a directory containing `SKILL.md`, the plugin loads without its skills.